A boot loop is what results when a Cardputer receives Cardputer-Adv firmware or the reverse. The mistake is possible because these two M5Stack models have the same form factor and the same ESP32-S3 chip while needing separate images. Hardware detection is no help until UIFlow is on the device: `detect.py` sees an identical native USB-JTAG VID and has no I2C probe before flashing. A user's bare "Cardputer", with no "Adv", is thus something Claude is instructed to ask about by the m5-onboard skill in the cwc-makers plugin.